A user with a device or drug idea may want only background research, or may want a whole protocol, and Anthropic's clinical-trial-protocol-skill handles the two needs separately. Stopping after Step 1 is Research Only Mode (Steps 0-1). Going all the way to Step 5 is Full Protocol Mode (Steps 0-5). Either way, the orchestrated workflow, published in the anthropics/healthcare GitHub repository, takes the intervention idea as its starting point.